Sometimes a question concerns only a few shapes or one section rather than everything on a board. To narrow Claude's attention in that case, drag over the region you care about and then ask your question about it. This drag gesture is how you focus on one area in Claude Whiteboards, the beta shared board where Claude organizes ideas into diagrams, flows, and groups.